**How to give Claude apps gateway an IAM identity on Amazon EKS**

Claude apps gateway is a private HTTPS endpoint that developers sign in to through their identity provider, and it forwards their Claude Code requests to Claude models on Amazon Bedrock. These steps follow Anthropic's AWS example, which is a working example for customer-managed infrastructure and not a supported production deployment.

1. **Check the prerequisites.** Install `kubectl` and `eksctl` locally. You need an existing EKS cluster that has an IAM OIDC provider and the AWS Load Balancer Controller. Pods can reach the RDS private endpoint only if the cluster is on the deployment's VPC (`$VPC_ID`). The `claude-gateway-db` security group must admit the cluster's pod or node security group in place of `$GW_SG`, the gateway security group used on the ECS track.

2. **Create the policies and the role.** EKS uses IRSA (IAM Roles for Service Accounts) for Bedrock credentials, not the ECS roles. Convert the two IAM policy documents you wrote earlier in the deployment into managed policies, then run `eksctl`:

```bash
BEDROCK_POLICY_ARN="$(aws iam create-policy --policy-name claude-gateway-bedrock-invoke \
  --policy-document file://bedrock-invoke.json --query Policy.Arn --output text)"
SECRETS_POLICY_ARN="$(aws iam create-policy --policy-name claude-gateway-secrets-read \
  --policy-document file://secrets-read.json --query Policy.Arn --output text)"

kubectl create namespace claude-gateway
eksctl create iamserviceaccount --cluster <your-cluster> --region "$AWS_REGION" \
  --namespace claude-gateway --name gateway --role-name claude-gateway \
  --attach-policy-arn "$BEDROCK_POLICY_ARN" \
  --attach-policy-arn "$SECRETS_POLICY_ARN" \
  --approve
```

The last command does three jobs. It creates a role whose trust policy federates on the cluster's OIDC provider, scoped to `system:serviceaccount:claude-gateway:gateway`. It attaches both policies, and it annotates the service account with the role ARN.

3. **Decide whether to keep the secrets policy.** Keep `claude-gateway-secrets-read` only if the pods read AWS Secrets Manager themselves, as happens with the Secrets Store CSI driver's AWS provider. Drop it if your Kubernetes Secrets come from somewhere else.